Amara, a freelance developer, has set up a public address where Zoom can notify her client's app. Anyone could send a request to that address, so she needs a way to check that an incoming call is authentic.

These notifications are webhooks, and Zoom Scribe webhooks have a verification scheme. The Scribe "Samples Validation" reference in the Zoom plugin for Claude (anthropics/knowledge-work-plugins) reports what Zoom's official scribe-quickstart confirms. Verification uses two headers:

```
x-zm-signature
x-zm-request-timestamp
```

The algorithm is HMAC-SHA256, a keyed hash, and the scheme uses a `sha256=` prefix. Amara's handler therefore needs to read both headers, use HMAC-SHA256 and account for that prefix in its comparison. For a working implementation she can look at the quickstart itself, at https://github.com/zoom/scribe-quickstart/, which is where this verification scheme was confirmed.